The `workflow_run.phase_started` payload has `workflow_run_id` and `workflow_run_phase_id`, and no name for the phase. In Claude Managed Agents (beta), the phase id today always equals the `id` of an entry in the `phases` list sent on `workflow_run.created` for that dynamic workflow run. A client finds the `name` in that list. The API doesn't promise that every started phase is listed, so the client falls back to the id when nothing matches.